Craft sellers use a shipping helper to ask what carriers charge and what they require for fragile parcels. The helper runs on Claude Sonnet 5.5 and has a search tool, and its prompt has already been cleared of language discouraging tool use. The developer still wants it to look up current details even when it seems sure.

Claude Sonnet 5.5 sometimes relies on training knowledge when a search would catch changes. When the product provides a search tool, this system prompt addition counters that tendency:

```text
Use the search tool to check specifics that may have changed since your training, such as what is allowed, required, or charged, even when you feel confident. For researched work such as a report or a comparison, gather current sources rather than writing from your training knowledge.
```

It matters most for research and support products like this one.